"Since when can we send Anthropic our comments on Claude?" a support team lead asks Daniel, who administers the organization at an online retailer. He wants to know whether someone turned the option on after it had been off, or set it for the first time.

The Claude Compliance API answers this. Calling `GET /v1/compliance/activities` lists the organization's activities, and `ClaudeOrganizationSettingsUpdated` activities carry an `updates` array of changed settings. The entry with type `product_feedback_enabled` records a change to the setting that lets members share product feedback with Anthropic. Its values are booleans or null:

```json
{
  "type": "product_feedback_enabled",
  "previous_value": false,
  "current_value": true
}
```

Daniel reads `previous_value` carefully. A `false` shows an earlier explicit value, while a null means the setting had not been set for the organization.